A release engineer closing out an incident has to write one line for teammates who will be on call later. Every build had passed during the problem, yet fewer tests were running than before, and he is unsure whether that even counts as an incident.

INC-2005, a fictional thread among the test fixtures of the On-Call Kit (GitHub repository anthropics/oncall-kit), ends with a line that fits his case. After a revert is merged and the count recovers, the character Priya Shah resolves the incident and records the lesson: "a green pipeline with a shrinking executed-test set is a coverage incident, not a quiet day."

A green pipeline is one that reports success, and the executed-test set is the group of tests that actually ran. In the invented scenario, that count had dropped 9% while pipelines stayed green, which Priya called "a coverage gap, not a failure."